**My Compliance Access Key has `read:compliance_org_data` and pulls connectors and plugins without trouble. That should be enough to read the related Activity Feed events too, right?**

No, the feed has its own scope requirement. `read:compliance_org_data` lets the key call the read endpoints of the Admin API's Plugins API and Connectors API, provided the Compliance API is on. To read the Activity Feed, a key needs `read:compliance_activities` or `read:org_audit`. A job that lists connector requests and also reads activities such as `admin_request_created` therefore needs `read:compliance_org_data` plus one of the two feed scopes. Remember that the Connectors API is in beta for Claude Enterprise organizations and isn't available to organizations with HIPAA readiness enabled.